**Q: What does review in anthropics/anthropic-sdk-go expect around tests and duplicated code? I'm fixing a bug and want to get it through the first time.**

Three items in the `REVIEW.md` of the Anthropic SDK for Go apply, and each is reported as Important. First, if the logic you are fixing exists more than once, a fix made to only one copy gets flagged. Second, a behavior change needs a test that fails before the change and passes after it. Third, a hand-written list of fields, variants or names that generated code also carries is flagged when a missed member would cause a bug and the list has no tripwire test.